**Can I edit tool output on its way back to Claude while using the runner?**

*My search tool returns big results that I'd like cached, and sometimes I want to reshape them first. I figured the SDK tool runner sends back whatever my function returns, untouched. Do I have to give up the runner?*

Keep it. The tool runner, the beta loop helper in the Claude SDKs that executes tools and returns their results, lets you mutate a tool result before it goes back to Claude. Both of your cases fit this hook. You can add `cache_control` to the result for prompt caching, and you can transform the output into the shape you want Claude to receive. Result modification is an SDK helper feature, not a separate API parameter.